**Q: We run Claude Code through a gateway, and I want to know what changed for auto mode in 2.1.337. Will it tell us when its check gets blocked?**

It will. Claude Code 2.1.337 improved auto mode on gateways, cloud providers and self-hosted runners. When auto mode's safety check is refused or may be blocked, either Claude or the session's error says so, and also says who can fix it.

That release made a second auto mode improvement, about brief answers. Auto mode now reads a short reply such as "yes" together with the question Claude asked, and it does so in more sessions than before. The sessions covered include Remote Control sessions and Team and Enterprise cloud sessions.